**The extra workspace header when porting a telemetry update to AWS**

Someone adapting a telemetry destination update from `api.anthropic.com` or from Google Cloud (Anthropic managed) to Claude Platform on AWS will find one more Anthropic header in the AWS curl example. Neither of the other two examples sends a workspace ID as a header, but the AWS request does, taking it from `$ANTHROPIC_AWS_WORKSPACE_ID`. The header's name is `anthropic-workspace-id`, and the line added to the Update a Telemetry Destination call looks like this:

```bash
-H "anthropic-workspace-id: $ANTHROPIC_AWS_WORKSPACE_ID"
```